**Q: Qlane has a tool for fetching one test session, but nothing for listing sessions or bugs, right?**

That's mistaken: it has listing tools for both. The Qlane connector, which appears in the Claude marketplace and tests apps in a real browser, includes five tools for reading test runs and findings:

- `get_test_session`
- `list_test_sessions`
- `get_test_result`
- `get_qa_baseline`
- `list_defects`

A QA baseline, in Qlane's terms, explores the app and writes its test cases. The listing says that a user can read what a run found, with each failed case showing what went wrong, the steps to repeat it and its evidence.